**Our retry job resent an old refresh token a few minutes after it was first used. I figured that would just fail harmlessly, but the customer is now unlinked. Why?**

That reuse ended the connection. In Linked billing (Claude Platform OAuth, beta), where a customer's Claude organization pays for your app's usage, reusing a refresh token more than 30 seconds after its first use ends the link, and the customer gets no email about it. Two other actions on your side are just as silent. Removing the test user who approved a connection from your app's **Test users** list ends that connection without email. Deleting your app ends every connection at once, also without email.